An IT administrator named Priyanka pushed a sandbox policy to every laptop on her team, and now Claude Code prints a warning. Engineers also say the `gh` hosts file, meant to be masked, has become unreadable to sandboxed commands. Her regular expression was `oauth_token:\s*\S+`, with no parentheses.

This is how Claude Code handles a broken `sandbox.credentials` entry in managed settings, the settings an organization deploys. If the entry fails validation but keeps a valid `path` or `name` and a `mode` of `mask` or `deny`, Claude Code degrades it to `deny` until someone fixes it. An `extract` pattern without a capturing group is one such failure, so she should add the group:

```json
"extract": "oauth_token:\\s*(\\S+)"
```

While degraded, a `files` entry locks `filesystem.disabled` just as an explicit `deny` entry does. It isn't enforced if managed settings turn filesystem isolation off.